**I'm designing two agents that hand off notes through one shared memory store. How stale can a read be on self-hosted versus cloud Managed Agents?**

On cloud environments, sessions see each other's memory changes almost immediately. Self-hosted environments have a delay, because each session's SDK worker (`EnvironmentWorker`, for Python, TypeScript or Go) keeps a local working copy and syncs it on an interval, 15 s by default.

A handoff needs two syncs: the writing session has to upload its change, and the reading session has to pull it down. Until both have happened, the second running session still sees the older content. The total is typically well under a minute. Those two sessions also need separate sandboxes, since one host can't mount the same store twice at once.